What gets a stalled plugin workflow moving again after key-related failures? A Claude Enterprise team might see uploads rejected with `400 cmek_key_network_blocked`, a library-marketplace delete refused with `400 cmek_key_disabled`, and lists showing `null` in encrypted fields such as `release_notes` and `display_name`. Each of these Plugins API effects lasts while the organization's key is unavailable. A single action clears them all: restoring the customer-managed encryption key.